# Code review: a first hand-written Claude Code mod

**The change.** A teammate is building `first-mod`, a Claude Code mod (a plugin with a code file whose functions run on events). It should count Claude's tool calls, display the number beside the spinner and offer a `/tally` command that prints it. The pull request contains `hooks/register.js`, a bundler configuration and this `hooks/hooks.json`:

```json
{ "modules": ["./hooks/register.js"] }
```

**Comment 1: the manifest is missing.** A mod needs a plugin manifest, and the finished layout has three files:

```text
first-mod/
├── .claude-plugin/
│   └── plugin.json
└── hooks/
    ├── hooks.json
    └── register.js
```

`plugin.json` is the manifest, `hooks.json` points to the code file, and `register.js` is the hooks module, which is the name for a mod's code. For this mod the manifest is ordinary, with four fields:

```json
{
  "name": "first-mod",
  "version": "0.1.0",
  "description": "Counts Claude's tool calls, shows the count beside the spinner, and adds a /tally command",
  "author": { "name": "Your Name" }
}
```

**Comment 2: fix the path.** The entry in `modules` is relative to `hooks.json`. Both files sit in `hooks/`, so the value should be `["./register.js"]`.

**Comment 3: remove the bundler configuration.** Claude Code loads `.js` and `.ts` files directly. The mod needs no bundler, no build step and no Node.js.

**Comment 4: check the code against your version.** Read the type declarations that Claude Code writes beside the mod, and run `claude plugin validate`. Between them you see which events and methods your Claude Code version offers and what Claude Code reads from your code.